A developer of a podcast show-notes service adopts a preview option from Claude in his Rust backend. He sets the new field on his request and assumes the library opts him in automatically, but the outgoing request carries no header naming the preview.

Beta features of the Claude API are named in a beta header. In the Rust SDK (also in beta), setting a beta field on the params does not add that header. He has to call `add_beta()` with the beta name himself. Server-side refusal fallbacks show the pairing: the `fallbacks` setter fills in the field, and `add_beta("server-side-fallback-2026-07-01")` supplies the header.

```rust
use anthropic::types::beta::messages::{BetaFallbacksParam, BetaMessageParam, MessageCreateParams};

let client = anthropic::Client::from_env()?;
let params = MessageCreateParams::new("claude-opus-5-6", [BetaMessageParam::user("Hello")], 16000)
    .add_beta("server-side-fallback-2026-07-01") // header
    .fallbacks(BetaFallbacksParam::Default); // field
let message = client.beta().messages().create(params).await?;
```